A caterer bidding for a year of corporate lunches notices that the agreement ends with several separately titled attachments. She asks how she can know that a review looked at those parts and did not stop at the main text.

The contract-review skill in Anthropic's Small Business plugin gives Claude a specific check. Its gotchas file says: "If a section heading mentions "Schedule," "Exhibit," or "Appendix," flag it explicitly and ensure it was read."

Two things are required by that instruction. Claude calls out the section, and Claude makes sure its contents were actually read. The check is there because, according to the file, contracts over 20–30 pages often keep their most dangerous terms in exhibits, schedules, or "Order Forms" at the back. When the caterer's attachments carry one of the three heading words, the skill has Claude flag them explicitly.